A Claude username (a unique public @name, in beta on Ultra plans) can be unavailable because it is in use, was previously used, is reserved, is too similar to another username, or is against Anthropic's rules. In those cases, choose a different one. Some usernames need a quick check so they go to the right person; if you're asked to verify one, follow the steps shown or contact support. People who can't get a name they think they should have, such as their own name, brand, or a fan or parody name, can ask support for a review, with no username promised.